**Why an error status does not deny an Inference hooks request**

Returning an HTTP error code can look like a natural way to reject a request, but Anthropic does not read it as a deny from an Inference hooks AI security server, the verdict service a Claude Enterprise organization hosts. A real denial is HTTP 200 with a body such as `{"action": "deny"}`. An error status, an unparseable body or an unrecognized `action` such as `"block"` hands the outcome to the organization's failure handling setting, which may let the request proceed uninspected. Each of these responses is classed as a webhook failure.